**`claudeCode.useCtrlEnterToSend`**

`claudeCode.useCtrlEnterToSend` is a keyboard setting of the Claude Code VS Code extension that changes which keys send a prompt. At its default of `false`, Enter sends the prompt. Once it is set to `true`, Ctrl+Enter or Cmd+Enter does the sending instead of Enter. You can find it by searching VS Code's settings for the full name.